**Review of a draft announcement about Claude Fable 5.2**

An engineering lead at a company on a usage-based Claude Enterprise plan drafted four sentences for staff. Each one needs a correction.

> "Fable 5.2 will stay off for us until an admin turns it on."

This is incomplete. On Enterprise plans, Claude Fable 5.2 is off until an admin enables it, but seven days after launch it is added to every role with any Fable model enabled. At that point any default set to a Fable model also moves to Fable 5.2. Only an admin's prior opt-out prevents this.

> "If Fable 5 works in your Claude Code, Fable 5.2 will too."

The minimum versions differ. Claude Code runs Fable 5 from version 2.1.170, Fable 5.1 from version 2.1.255, and Fable 5.2 from version 2.1.321. Staff should be told to be on 2.1.321 or later.

> "Fable models are limited to the chat apps and Claude Code."

The list is longer. Besides Claude on the web, Claude Mobile, Claude Desktop, and Claude Code, Fable models can be used in Claude Cowork, Claude Design, Claude for Microsoft 365, and Claude Tag.

> "Half of our weekly limit on Fable is free."

That rule belongs to Max and Ultra plans and to premium seats on Team and seat-based Enterprise plans. A usage-based Enterprise plan is billed at standard API rates for Fable models. The company's applications that call Fable models through the Claude API are billed at standard API rates as well. The announcement should point to the API pricing page for current per-model prices.